**Don't lend Claude your own login**

A founder at a small agency wants Claude in Slack to update the project tracker. To save time she is about to paste in the credential for her personal account.

Claude Tag calls for a dedicated identity instead. For each service added through a connector (the connection that holds a tool's credential), connect an identity the organization controls, such as a `claude@yourcompany.example.com` seat or the tool's native service account, rather than a personal login.

There are two practical gains. A dedicated account keeps Claude's actions separately auditable in each tool's logs, so her edits and Claude's edits can be told apart. It also lets her revoke Claude's access without affecting a person. Because everyone in the channels where a connector applies shares its credential, her own login would have exposed whatever it can read or write to all of those members.